# Design note: retiring a status line that was built for links

**Background.** Our Claude Code setup has a custom status line, the bar at the bottom of the interface that shows what a shell script prints. It was created to surface links for IDs mentioned in conversations, and it also shows git status. This note reconsiders both jobs.

**Links.** Claude Code has a setting for this purpose. `footerLinksRegexes` adds clickable link badges to the footer when an ID appears in the conversation, and it requires no script. We will move the links there and drop that part of the script.

**Git status.** Developers who still want git information should keep a status line and check how often it runs. With `refreshInterval` unset, the command runs only on events. Our workflow has background subagents changing git state while the main session sits idle, which is one of the two cases the field is meant for; the other is time-based output such as a clock. The value is in seconds, the minimum is `1`, and the timed runs supplement the event-driven updates:

```json
{
  "statusLine": {
    "type": "command",
    "command": "~/.claude/statusline.sh",
    "refreshInterval": 5
  }
}
```

**Removal.** Developers who only used the links can disable the status line in either of two ways. One is to tell the `/statusline` command to remove it, for instance with `/statusline clear`, `/statusline delete` or `/statusline remove it`. The other is to delete the `statusLine` field from settings.json by hand.